# Five mistaken assumptions about workflow runs in Claude Managed Agents

In the Claude Managed Agents beta, an agent can write a workflow (a program that runs many agents and combines their results) and start a workflow run that executes it. The following beliefs about runs are wrong.

**"Each worker agent reports to the session's main agent."** An agent in a run returns its result to the workflow program instead. The program then determines which agents run next, and it writes their prompts.

**"The session's agent has to sit and wait until the run finishes."** The server executes the workflow in the background. The agent that the session runs may keep working, end its turn or check on the run. A session isn't limited to one run either, since several can be open at the same time.

**"Following and stopping a run both happen without the agent."** You do follow runs yourself, on the session's event stream. Stopping goes through the agent: you ask it to stop the run.

**"An answer always arrives the moment a run ends."** Normally the session's agent gets a turn at that point to read what the run did, and it can answer you or begin another run. There are cases where that turn is delayed or never comes.

**"Transcripts vanish when the work is over."** Sessions are stateful resources, and their transcripts stay until you delete them. Workflow runs are not eligible for zero data retention (ZDR). The one exception is self-hosted Managed Agents under Legacy ZDR.